**Could I fetch a stale profile if I retrieve it the moment a Claude user profile webhook event lands? Should I add a delay?**

No delay is needed for that. Anthropic sends a user profile event only after the profile shows the change, so `GET /v1/user_profiles/{id}` returns that change or a later one.

The real hazard is ordering, since events might arrive late or out of order. A late `user_profile.enforcement_action_opened` could reach you after the restriction or ban has already ended, and the retrieved profile would then no longer list that action. Act on the profile's current state, not on the sequence in which events arrive.

Organization webhooks are in beta on the Claude API, and delivery of the user profile events isn't live, so Anthropic doesn't send them.